Price the same token counts twice, then divide. In the first pricing, all input tokens are charged at the input price; in the second, they are charged the way a customer's organization on the Claude Platform is metered, with cache reads and cache writes, and with each task's opening request counted as a cache write. Output tokens stay the same in both. Anthropic applied this to recorded usage from Claude Opus 5.5 and Claude Sonnet 5.5 on 478 SWE-bench Pro problems. The first cost divided by the second is the prompt caching factor.